**Getting the strengths of semantic and lexical search together**

A developer who has both an embedding-based semantic search and a BM25-based lexical search does not have to pick one of them. A user's question can go to both, with the two result sets merged afterward. Claude Academy's Building with the Claude API course teaches this hybrid design in Python, with `VectorIndex` handling the vector embeddings and `BM25Index` handling the lexical side. The combined system is its multi-index pipeline for retrieval-augmented generation (RAG).